**I've set up plenty of language servers by hand. What are the manual steps for the one behind Claude Code's jdtls-lsp plugin?**

There are three steps for installing Eclipse JDT.LS, the Java language server used by the jdtls-lsp plugin for Claude Code. First, download it from the Eclipse JDT.LS releases at https://download.eclipse.org/jdtls/snapshots/. Second, extract the download to a directory; the plugin's README offers `~/.local/share/jdtls` as an example. Third, create a wrapper script named `jdtls` in your PATH. The README requires this manual route on Linux distributions other than Arch Linux. The plugin also needs Java 17 or later, as a JDK and not just a JRE.